Tomás writes test scripts that drive a browser against his team's MCP servers. His script starts the testing UI in a container, and then he scrolls through the container's output by hand to copy an access value into the script before it can continue.

The value he is copying is the session token of the MCP Inspector. When the Inspector runs in Docker, there are two ways to get it. Reading it from the container logs works for a person at the keyboard. For automation, the token can be pinned to a known value with the environment variable `MCP_INSPECTOR_API_TOKEN`:

```bash
TOKEN="$(openssl rand -hex 24)"
docker run --rm -p 127.0.0.1:6274:6274 \
  -e MCP_INSPECTOR_API_TOKEN="$TOKEN" \
  ghcr.io/modelcontextprotocol/inspector
```

The script now holds the token before the container starts, and Tomás no longer has to search the logs.